`anthropic.AnthropicBetaContextManagement2025_06_27` is the Anthropic Go SDK constant for the beta under which the Claude API clears old tool results through context editing. It goes into `Betas` on `anthropic.BetaMessageNewParams`. Alongside it, `ContextManagement.Edits` receives an entry whose `OfClearToolUses20250919` member points to an `anthropic.BetaClearToolUses20250919EditParam`, and `client.Beta.Messages.New` sends the request.

```go
Betas: []anthropic.AnthropicBeta{anthropic.AnthropicBetaContextManagement2025_06_27},
ContextManagement: anthropic.BetaContextManagementConfigParam{
    Edits: []anthropic.BetaContextManagementConfigEditUnionParam{
        {OfClearToolUses20250919: &anthropic.BetaClearToolUses20250919EditParam{ /* ... */ }},
    },
},
```